**Migration checklist: moving refusal handling from the Messages API to Claude Managed Agents**

Code that handles refusals on the Messages API doesn't carry over unchanged to Claude Managed Agents. A refusal is a safety classifier's decline, and the two products report it in different places and shapes. Work through these items when you port a handler.

**Change where you look.** The Messages API returns a 200 response with `stop_reason: "refusal"`. Managed Agents delivers the news as a session event named `session.status_idle`, so the check moves into your event handling.

**Change the comparison.** A string test on `stop_reason` becomes a test on two nested fields:

```python
# Messages API: parsed response body
refused = message["stop_reason"] == "refusal"

# Managed Agents: parsed session.status_idle event
reason = idle.get("stop_reason") or {}
details = idle.get("stop_details") or {}
refused = "refusal" in (reason.get("type"), details.get("type"))
```

On the Messages API, `stop_reason` is the field to check. In Managed Agents, either field may be the only one that shows the refusal.

**Keep the null guard.** Any Managed Agents turn that ended without a refusal has `stop_details` set to `null`, which Python parses as `None`. The `or {}` handles that case.

**Swap the type definitions.** Look under `beta/sessions/events` in the Claude API reference for `beta_managed_agents_session_refusal` and `beta_managed_agents_session_refusal_stop_details`.

**Revisit fallback.** If your deployment is self-hosted Claude Managed Agents, Model fallback lets your server ask for a fallback model for you after a refusal. Review that feature before you port retry logic written for the Messages API.